**A pairing session on the tunnel token**

Priya was taking over an MCP tunnel on Claude Platform, a research-preview feature that routes traffic to MCP servers in a private network. Tomas opened the tunnel's detail page in the Claude Console and pointed to **Connection**.

"There are two fields," he said. "**Domain** is the assigned value, in the form `abcd1234.tunnel.anthropic.com`. Each route on our proxy is a subdomain of it. **Token** is the secret that our tunnel stack dials in with."

Priya asked how to read the token. Tomas explained that the eye icon, labeled **Show token**, fetches it, and the copy icon copies it for the stack's secret store. "Revealing it leaves a record," he added. "Every reveal goes into the organization's Compliance API activity log, and so does every rotation."

"If I click **Rotate token**, does the tunnel go down?"

"The current token is invalidated and a new one is issued," Tomas said. "The cloudflared connections that are already established are not severed by that. So the order is to rotate, redeploy the stack with the new value, and let the old connections drain."

Priya noted that the old value would be invalid from the moment of the click, so the secret store had to be updated as part of the redeploy. Tomas agreed and checked her role. Rotating the token takes the admin role in the organization, while the developer role can only view the **MCP tunnels** page and tunnel details.